**Removing the Documents plugin or MCP server**

If your Claude Code setup still includes the Documents plugin or the Documents MCP server, it refers to a Model Context Protocol server that Anthropic has retired. The step to take is removal, done by uninstalling the plugin or by deleting the MCP server from your setup. The message that prompts this cleanup reads `Anthropic retired the Documents server`.